Gathering everything about one client for a proposal can start with the client's name. If the discovery notes, RFP and competitive analysis carry that name in their titles, a user can ask Claude to look for documents whose titles contain it, then add general files such as the company's standard pricing sheet. Claude combines what is relevant into the slides. This title search depends on the Google Drive integration being enabled in Claude.